After one of its clients is accepted into Anthropic's Cyber Verification Program, the maker of a Claude-based log-investigation tool drafts an announcement: "Our platform is now approved." The sales team expects the other clients to benefit too.

The announcement would be wrong. An end customer's approval for an Anthropic program, such as the Cyber Verification Program, belongs to that end customer, not to the platform it uses.

What the toolmaker does need is a user profile for that client. User profiles on Claude Platform let Anthropic tell one end customer's requests apart from others, and they are required for end customers who use an Anthropic program through your platform. The toolmaker creates the profile once with `POST /v1/user_profiles` and sends its `uprof_` ID on every Claude API request made for that client.